Something keeps running during Elif's Claude Code sessions, and she wants to adjust it. She inherited the setup from a colleague, knows it is a hook, and has searched settings.json without finding it.

The `/hooks` command in Claude Code is the place to look. She opens it and selects the hook to see its detail screen. In version 2.1.281, released on September 23, 2026, that screen was improved to state what kind of hook it is and where it can be changed; earlier it always pointed at settings.json. The same release reworded three notices in `/hooks`, those for hooks being disabled, for safe mode and for managed-hooks-only, so that each said in one plain sentence what was happening. If her detail screen still just names settings.json, `claude --version` shows whether she is below 2.1.281.